Lena, a bioinformatician, has been working with Claude Code for an hour on an analysis script when the session dies. The terminal shows `oh no: Bun has crashed`. A labmate mentions that the same thing happened to him last week, except that his screen said `Bus error`.

In Claude Code these two messages belong together when they appear while a session is running. The fix for both is to keep the executable readable. The executable is the Claude Code program file itself, the one that starts when Lena types `claude`.

The timing is part of the diagnosis: the crash came in the middle of a running session, after Claude Code had installed and started. Lena therefore checks whether anything on her machine made that program file unreadable during the hour, and she makes sure that it stays readable in later sessions.